Three conditions together let Claude Desktop on 3P drop a previously remembered proxy without a restart: the OS or PAC (proxy auto-configuration) script now answers with a direct connection, the inference endpoint accepts a connection, and the old proxy accepts none. Sessions launched through a corporate launcher are left out of this test. The sessions that benefit from it are local Code sessions, and the app performs it just before one begins.